A developer evaluating a real-estate listing writer doesn't have the full report builder on disk, so the claude-api skill's `/claude-api build-eval` workflow fell back to `build-report-lite.mjs`. She opens `report.html` before sharing it and finds one column entirely empty.

Verifying a lite report takes a few checks. The header's variant count and case count should match what she ran, a variant being one version of the app under test. Every per-variant column should also show numbers.

A blank column has two possible causes. The runner script's `grade` output may not be in the `{metric_id: number}` dict form, which maps each metric id to a numeric score. Alternatively, every rep (repeated run) had a non-ok `status`. She looks at the `grade` shape and the `status` values for that variant to tell which one applies.